tau2-bench accepts Python 3.12 and 3.13, but the setup guide for Anthropic's Picking the Right Model workshop prefers 3.12 when it is available. Python 3.13 removed `audioop` from the standard library, and tau2's base install imports that module unconditionally. Anyone who ends up on 3.13 must install one more package after the main install, in this order:

```bash
pip install -e .
pip install audioop-lts
```